**Briefing: single participant video in Zoom RTMS (March 2026)**

**What changed.** In March 2026, Zoom RTMS gained a pattern for selecting one participant's camera stream at a time. It is described in `skills/rtms/references/media-types.md`, a reference file in the RTMS skill of the partner-built Zoom plugin for Claude, in the GitHub repository anthropics/knowledge-work-plugins. That file covers the data formats for RTMS audio, video, transcript, chat and screen share.

**Intended uses.** The reference names three: vision processing for an individual user, a feed that a moderator selects, and deterministic participant focus instead of active speaker switching.

**Configuration.**
1. Set the video `data_opt` (the data option) to `VIDEO_SINGLE_INDIVIDUAL_STREAM`.
2. Subscribe to `PARTICIPANT_VIDEO_ON` / `PARTICIPANT_VIDEO_OFF`.
3. Send `VIDEO_SUBSCRIPTION_REQ` with the `user_id` of the chosen participant.

**Limit.** Only one individual participant video stream is currently supported at a time, so this is not a way to subscribe to multiple participants. Sending a new subscription overrides the earlier participant's stream.

**Handling video data.** RTMS media is consumed through handlers of the form `RTMSManager.on(event, callback)`. The `video` callback receives `{ buffer, userName, timestamp }`, the same shape as the `audio` and `sharescreen` callbacks, while `transcript` receives `{ text, userName, timestamp }`. What the buffer holds depends on the event: PCM 16-bit samples for audio, a JPG/PNG image or H.264 frame for screen share, and H.264 NAL units for video, which can be decoded with FFmpeg, saved or streamed.

```javascript
RTMSManager.on('video', ({ buffer, userName, timestamp }) => {
  // buffer = H.264 NAL units
  videoDecoder.decode(buffer);
});
```